**Three questions that decide which key encrypts stored data on Claude Platform**

An organization that sets up customer-managed encryption keys (CMEK) supplies its own key for encrypting data on Claude Platform. That key doesn't reach everything, and three questions explain much of the boundary.

*When was the data written?* Anything written before the customer's key took effect remains encrypted with Anthropic's key. After that point, the customer's key encrypts message content, files, and attachments. It makes no difference whether a file was sent inline with a request or uploaded with the Files API. Backups and snapshots inherit the key.

*Does the data persist?* Data that isn't at rest is encrypted with Anthropic's key, and so is data whose time to live (TTL) is shorter than 24 hours. Cache is an example.

*Which feature stored it?* The customer's key covers MCP and tool configuration, and it covers what the Batch API and the Skills API store at rest. It also covers data stored at rest by web search, web fetch, code execution, bash, text editor, structured outputs, computer use, and browser use, and by three beta features: the MCP connector, the advisor tool, and context management.

Falling outside the customer's key doesn't make a feature unusable. Features whose data is encrypted with Anthropic's key stay available, and some of them can be turned off in **Settings**. There is also an exception that concerns individual records: Anthropic can preserve specific records in three narrow cases, and those preserved records are encrypted with Anthropic's key.